**What are `env -u` and `--norc` doing in the `run_bash` function of Anthropic's orchestration mode example?**

They keep Claude API credentials out of the shell commands that the model requests. The Python code is:

```python
without_keys = ["env", "-u", "ANTHROPIC_API_KEY", "-u", "ANTHROPIC_AUTH_TOKEN"]
proc = subprocess.run(
    [*without_keys, "bash", "--norc", "-c", command],
    cwd=WORK_DIR,
    capture_output=True,
    text=True,
    errors="replace",
    timeout=BASH_TIMEOUT_SECONDS,
)
```

The two `-u` options unset `ANTHROPIC_API_KEY` and `ANTHROPIC_AUTH_TOKEN` for the command. `--norc` skips `~/.bashrc`, which could export those keys again. Neither step makes a sandbox: `run_bash` is example code only, and commands still run with the launching process's permissions.